The loop in a brewery's batch-planning bot prints whatever text comes back and moves on. Its developer has enabled automatic summarizing on the bot's message thread (an append-only Claude Messages API conversation) and asks what the loop must now watch for.

With threshold compaction (beta headers `message-threads-2026-08-12` and `compact-2026-01-12`), the thread works as usual below the trigger, so every response needs a check for a `compaction` block. At the trigger, the API writes the summary and stops with `stop_reason` `"compaction"`.

Next, inspect the block's `content`. A `null` value means no summary was written, and `stop_reason` may then be `"refusal"` if safeguards blocked it, so testing `stop_reason` alone is not enough. Never start a new thread from a `null` block: it would hold none of the conversation. The `compact_20260112` edit needs `pause_after_compaction: true` and no `instructions`, on the Claude API, Claude Platform on AWS, or Claude in Microsoft Foundry.